A product manager at a design-tool company watches new sign-ups leave within days, long before they learn enough to make something useful. She looks for a company that named the same problem and found where to attack it.

Bubble, a no-code app development platform, described this situation in its Claude customer case study. Bubble believes non-coders should build apps by speaking to a computer in their own language rather than in code. Before AI, though, visual development languages required a significant time investment to learn, and new users often churned, meaning they quit, before reaching the moment where things clicked. Zachary Tessler, AI Engineering Lead at Bubble, put the priority this way: "The #1 business challenge we solved was showing value to users faster." Bubble's answer included a Claude-powered generator that created full working apps from prompts.